Plans changed at a scooter-repair network: the Google Cloud Storage bucket it told Anthropic about last week was never put to work, and a developer wants her Python script to withdraw the entry.

That entry is an External Storage, Anthropic's record of a bucket in customer-owned storage for Enterprise Frontier Safeguards (beta) on Claude Platform. The Admin API can delete it, provided that no workspace has ever used it. Its status is then `pending_configuration` or `available`, and removal is immediate. With the Python SDK:

```python
client = anthropic.Anthropic()

deleted = client.beta.organization.external_storage.delete(
    "estrg_01SDCCSbTxrXDpWc1phhtcfK"
)

print(f"id: {deleted.id}")
```

The returned object carries the record's `id`. Only Anthropic's record goes away; the bucket and Anthropic's grants remain in her Google Cloud project. If the call fails, `error.details.error_code` gives the cause.